**Q: People on my team run Claude Code on several computers. Is there a way to tell from the telemetry which machine a session ran on?**

Set `OTEL_RESOURCE_INCLUDE_HOST=1`. Claude Code then adds the machine's name and ID to the OpenTelemetry resource attributes of its metrics, events and traces, so one variable covers all three kinds of data.

```bash
export CLAUDE_CODE_ENABLE_TELEMETRY=1
export OTEL_RESOURCE_INCLUDE_HOST=1
```

The option is disabled by default, so you need to turn it on yourself. It requires Claude Code v2.1.326 or later, which is the first thing to check on any computer whose name and ID don't show up.